Order of operations is the open question at a meal-kit company. Its subscriber-facing recipe features live in one Claude Platform organization, and the staff analytics bot lives in another. A developer suggests signing in from the staff side first, "just to preview the form."

Even a preview carries risk. On Claude Platform, opening the Verification Portal (Anthropic's site for program applications) from the internal organization before approval can block the link between the two organizations later. For Enterprise Frontier Safeguards (EFS, in beta), a company that serves customers from a separate organization follows this sequence:

1. Apply from the customer-serving organization.
2. Leave the portal unopened from the internal organization during review, which can take several weeks.
3. After approval, link the internal organization.

Other Claude organizations can also be linked once approval arrives.